# SSH sessions in Claude Desktop's Code tab: changes of October 13 and 15, 2026

An SSH session in the Code tab of Claude Desktop works with Claude Code on a remote host. Two consecutive releases changed how these sessions connect, survive interruptions, and ask for approval.

## Connecting

On Windows, v2.37337.1 (2026-10-13) narrowed the choice of client to an `ssh.exe` found on `PATH`. A script named `ssh` (`.bat`, `.cmd` or `.ps1`) was no longer run in its place.

Third-party (3P) deployments got two related configuration changes in that release. On every platform, an `sshTransport` (beta) value that cannot be read, such as a misspelling, began counting as `builtin` rather than the default engine. In the Setup window, an empty `sshHostAllowlist` (beta) gained a choice between "Not set" and "Allow none"; the second option saves and exports an empty list. An empty `coworkEgressAllowedHosts` list received the same choice.

## Surviving interruptions

Version 2.42304.0 (2026-10-15) added two abilities for 3P deployments, with different platform coverage:

| Event | Behavior added | Platforms |
|---|---|---|
| The app restarts | The SSH session carries on | macOS and Linux apps |
| Claude Code on the host is lost mid-task while the app is running | The app restarts it and continues the task, even with nobody at the computer | Every platform |

## Approving MCP tools

The same 3P release extended `mcpPersistentAlwaysAllowEnabled` to Code sessions over SSH, along with those on the device and in WSL. With the key set to `false`, a prompt for an MCP tool shows "Allow for this session" where "Always allow" would otherwise be. Scheduled tasks then offer no lasting approval unless `mcpScheduledTaskApprovalLifetimeDays` is one day or more.